**Claude Code says my folder "couldn't be resolved to a real location." Did it just lose access to my files there?**

No, file access is exactly what it was before. The message comes from running `/add-dir` on a subdirectory of your working directory:

```text
packages/app couldn't be resolved to a real location, so its skills, commands, and agents weren't loaded. Check that it is a directory inside the working directory and try again.
```

Before loading a subdirectory's skills, commands, and agents, Claude Code resolves symlinks to find where the directory really is. Here it couldn't determine that location, so it loaded none of the directory's `.claude/` content. That skipped load is the only thing the message reports.

Confirm that the path you typed names a real directory inside the working directory, then run `/add-dir` again.